`mcp-tunnel-setup` is the name that selects the setup Job and its objects in a Helm install of the Claude Enterprise MCP tunnel stack. If a failed setup Job or its pods remain after you delete a compromised tunnel's credentials, remove them:

```bash
kubectl delete job,sa,role,rolebinding,netpol -n mcp-tunnel \
  --field-selector metadata.name=mcp-tunnel-setup
```

On Argo CD, an object might still stay. In that case, remove its `argocd.argoproj.io/hook-finalizer` finalizer, for example with `kubectl edit`.